**Q: Quick side questions in Claude Code without cluttering the conversation. Possible?**

Use the `/btw` command. It answers a quick question without adding anything to the conversation history. Suppose you're in the middle of a feature and want to ask something small that has no bearing on the rest of the task. With `/btw` you get the answer, and the exchange stays out of the history. That helps in long Claude Code sessions, because old context is re-read on every turn and keeps counting toward your usage.